# What can be undone and what cannot: EFS customer-owned storage on Amazon S3

Mistakes with an Amazon S3 bucket that serves as customer-owned storage for Enterprise Frontier Safeguards (EFS, in beta) differ in how far they can be reversed. The four cases below show the range.

**Reversible until a deadline.** A scheduled deletion of the bucket's AWS KMS key carries a chosen waiting period of 7 to 30 days. Inside that window, the remedy has two parts: cancel the deletion, then enable the key. The second part is required because AWS leaves the key disabled after the cancellation. When the window closes, AWS KMS deletes the key, and what it encrypted becomes unreadable to everyone.

**Possibly reversible.** An interval in which Anthropic can't write Sealed Safety Data to the bucket doesn't heal when the bucket does. Anthropic must run a recovery afterward, and that recovery can fail, so data can be lost despite a correct repair. Restore the bucket as soon as you can. If writes fail for more than about an hour, notify your Anthropic account team at once, then notify them again when the bucket works.

**Not reversible by imitation.** Deleting a bucket that a workspace has used can't be patched by creating another with the same name. As long as its entry is listed under **Storage destinations** on the Claude Console's Data retention page, avoid the old name and set up a new bucket with a new one.

**Avoidable through ordering.** A workspace's open Safety Cases are answered with a response file. Anthropic might not read that file if the workspace's bucket is changed or removed first. Respond to the open cases, wait until they close, and only then alter the bucket.